Marketers who want Claude Cowork workflows running on their own accounts may have questions about connectors and scheduling. Anthropic lists practical answers on those two topics, and on getting such workflows running on one's own accounts, among the learning points of an on-demand webinar. The workflows in question are ones like Austin Lau's morning briefing, Google Ads search term audit, and live reporting dashboard, and the webinar is titled "How Anthropic's marketing team uses Claude Cowork".